**Q: Sorting Compliance API local sessions by product. What string do I match for Microsoft 365, and what for Claude Science?**

Look at the `product_surface` value. When the local session endpoints were extended on August 26, 2026, in beta for Claude Enterprise organizations, Claude Science sessions carried the value `claude_science`, so an exact match works there.

Claude for Microsoft 365 sessions, from Excel, PowerPoint, Word, and Outlook, used values beginning with `office_agents`. Match on the prefix:

```python
is_science = product_surface == "claude_science"
is_microsoft_365 = product_surface.startswith("office_agents")
```

Reading these sessions took your existing Compliance Access Key and the `read:compliance_user_data` scope.